A web developer at a language school is wiring up online classes and cannot find, anywhere in Zoom Marketplace, the value that names a class session or the name each student will appear under. Neither comes from Zoom. The Video SDK environment variable reference in the Zoom plugin, a partner-built Claude plugin in Anthropic's knowledge-work-plugins repository, lists two variables as runtime values. `VIDEO_SDK_SESSION_NAME` is the session/topic identifier, and it is created by the app's own workflow. `VIDEO_SDK_USER_NAME` is the display name in the session, taken from the app's user profile or context. For the school, that means the code that sets up a class produces the session name, and the student's profile in the app supplies the display name, both while the app runs rather than once at setup.